After creating a Workspace through the Claude API, a caller can read the new Workspace's ID, its name and the hex color code that the Anthropic Console uses to represent it. These values arrive as `id`, `name` and `display_color`, alongside a `type` field that never holds anything but `"workspace"`. The object that carries them is called `BetaWorkspace`, and it is the response to `POST /v1/organizations/workspaces`, the beta Create Workspace endpoint.